A peak of 171,935 context tokens was recorded for the first research session in the Claude Cookbook context engineering tutorial (March 20, 2026), even though that agent wrote its findings to `/memories`. Context stood at 168,218 tokens on the turn when the notes file was created and at 171,354 on the next turn, so saving notes removed nothing from the window. The run shows that the Claude API's memory tool, `memory_20250818`, serves later sessions and leaves the current session's context growth untouched.